**Our plugin is just skill text. Why would plain text get it rated `privileged`?**

Skill text can carry commands. In the Claude Enterprise Plugins API, `reach` summarizes how far a plugin version extends on members' machines and beyond, and a version meets a `privileged` condition when one of its skills or commands has the syntax for a shell command below its frontmatter. The reason is that Claude Code can run such a command before sending the text to Claude.

The condition also covers indirect cases: text that an argument or a plugin option can turn into such a command counts as well. So check the bodies of your skill and command files for both literal shell command syntax and text that an argument or option could convert into it.